The Intuit QuickBooks plugin for Claude was announced in the Claude changelog on December 7, 2026, in an entry titled "Bringing QuickBooks Financial Platform into Claude." The plugin replaces the older Intuit QuickBooks connector, which is retiring. People who work with QuickBooks in Claude can keep doing so by switching to the new plugin.